An operations lead at a property management firm notices that her desktop agent uses its full toolkit early in a long run, then seems to stop reaching for some of it.

Anthropic reported this behavior in its May 13, 2026 guide "Best practices for computer and browser use with Claude," which covers Opus 4.6, Sonnet 4.6, Haiku 4.5 and Opus 4.7. On long sessions, the executor model, the one running the agent loop, can forget which tools are available or which ones it should prefer.

Two short reminder patterns helped in Anthropic's testing. A batch reminder points the model back to `computer_batch` or `browser_batch`, which run several sub-actions in one call. An advisor reminder says that the advisor tool (beta), a stronger model to consult, is still available. Anthropic lists both among experimental techniques that show promise but aren't yet blanket recommendations.